**Frontend Performance checks in performance-optimization.md**

In Anthropic's guide to CLAUDE.md files, `performance-optimization.md` is a sample Claude Code custom slash command: a saved markdown prompt that asks Claude to find performance bottlenecks. Its Frontend Performance heading holds six items, among them render-blocking resources, lazy loading, DOM reflows and list virtualization:

```markdown
### Frontend Performance
- Render-blocking JavaScript or CSS
- Missing code splitting or lazy loading
- Unoptimized images or assets
- Excessive DOM manipulations or reflows
- Missing virtualization for long lists
- No debouncing/throttling on expensive operations
```